**Quick check on Zoom's React Native `joinMeeting`: the meeting number goes in as a number, right?**

No, at least not in the React Native join-meeting example from the Zoom plugin, a partner-built Claude plugin in the anthropics/knowledge-work-plugins GitHub repository. There `meetingNumber` is a quoted string. `zoom.joinMeeting`, from `@zoom/meetingsdk-react-native`, receives a single object, and the example fills in four fields: `userName`, `meetingNumber`, `password` and `userType`. Only `userType` is numeric, with the value `1`.

```tsx
import { useZoom } from '@zoom/meetingsdk-react-native';

const zoom = useZoom();

await zoom.joinMeeting({
  userName: 'participant-name',
  meetingNumber: '123456789',
  password: 'meeting-password',
  userType: 1,
});
```

The strings `'participant-name'`, `'123456789'` and `'meeting-password'` are placeholders, to be replaced with the real participant name, meeting number and password.